A credibility problem is the best outcome for a declaration that speaks in the declarant's voice when someone else wrote it, in the view of one Claude skill for litigators. The skill accepts that US depositions, declarations and affidavits are not governed by PD 57AC, the England & Wales rule on trial witness statements, yet it carries the same own-words discipline over to them. This guidance appears in `brief-section-drafter`, part of the litigation-legal plugin in Anthropic's claude-for-legal repository.